# The subscription and the content on Claude Platform on AWS

Two things travel through Claude Platform on AWS: a commercial subscription and the content of API calls. Following each in turn shows how AWS and Anthropic divide the service.

## The subscription

The commercial relationship starts in the AWS Console, on the **Claude Platform on AWS** service page. The Sign-up page presents three documents, one from Anthropic (the End User License Agreement) and two from AWS (the AWS Privacy Notice and the AWS Customer Agreement). After you agree and click **Continue**, AWS takes care of the AWS Marketplace subscription on your behalf. This lasts a few minutes, during which you should stay on the page with the **Sign-up in progress** banner until it redirects you. An organization that has a private offer from Anthropic is prompted to accept it in AWS Marketplace, because the Console looks the offer up.

## The content

Prompts and outputs are handled by Anthropic, which processes and stores them on AWS infrastructure. One exception depends on the age of the workspace: if it was created before September 18, 2026, 00:00 UTC, Anthropic might process and store that content outside AWS. For a description of how content and metadata are processed and stored, consult Anthropic's data use policies.

## What a migrating team notices

For a team arriving from an existing Anthropic organization, most of what feels new lies in billing and authentication, the two areas that AWS handles. Daily work with the API proceeds as on the first-party Claude API. The documented feature limitations are the exception, since some platform features differ and some are not supported.